A `tool_result` carrying `is_error: true` leaves Claude with two possible next moves on the Claude API when a client tool, one run by your code, failed during execution. Claude can issue a new `tool_use` block that calls the tool again, or it can tell the user what happened. The first move sends your loop around once more, so the loop should limit how many retries it allows.